**Printing a Claude Enterprise roster with the most recent joiners on top**

*I want a quick script that shows who joined our Claude Enterprise org lately, with their roles. Do I have to sort the results myself?*

No sorting is needed, because the Admin API returns members newest first. With `ANTHROPIC_API_KEY` set to an Enterprise Admin API key that has the `read:members` scope, this Python SDK code prints each member's ID, email address and role:

```python
client = anthropic.Anthropic()

users = client.organization.users.list(limit=20)

for user in users:
    print(f"{user.id}: {user.email} ({user.role})")
```

The loop does not stop after 20 people. The SDK requests further pages as you iterate, so `limit=20` only controls how many members arrive per page.